**Out of credits, out of context, or no model**

Three problems in Claude Code share a consequence: the model a turn needs is unavailable, the credit balance has run out, or the context overflowed and auto-compaction failed to resolve it. None of these goes away until you act. When a turn fails for one of these reasons, among others, Claude Code prints a warning naming the cause and removes the completion condition you set with `/goal`, which you then set again after the fix.